As a filter on the Files API list operation, `scope_id` restricts the results to one Claude Managed Agents (beta) session. In REST it is a query parameter:

```
?scope_id=<session_id>
```

The value is the session ID exactly as `sessions.create()` returned it, for example `sesn_011CZx...`. The API validates the prefix of the ID, so it must be passed verbatim. Using the filter also requires the `managed-agents-2026-04-01` beta header.